**Q: Audit event for a federation rule getting archived?**

That is `platform_federation_rule_archived`, one of the activity types listed by the Claude API's `GET /v1/compliance/activities` endpoint. An OIDC federation rule is what lets tokens from a federation issuer authenticate as a service account, a user or an OAuth app, and this activity records that one such rule was archived.

The `federation_rule_id` field carries the archived rule's tagged ID. The same field name appears on `platform_federation_rule_created`, so you can match an archive event to the rule's creation event. To list only archivals, use the type filter:

```
GET /v1/compliance/activities?activity_types[]=platform_federation_rule_archived
```

Keep paging until `has_more` is `false`, since a page can hold fewer than `limit` activities.